`stream.text_stream` yields the text of a Claude API response as it arrives, and `stream.get_final_message()` returns the full message afterward. In the Python SDK, both are used inside the same `with client.messages.stream(...)` block, where `client` is the SDK client. The loop prints each piece with `end=""` and `flush=True`. The final message then provides the output token count in `usage.output_tokens`.

```python
with client.messages.stream(
    model="claude-opus-5-6",
    max_tokens=64000,
    messages=[{"role": "user", "content": "Hello"}]
) as stream:
    for text in stream.text_stream:
        print(text, end="", flush=True)
    final_message = stream.get_final_message()
    print(final_message.usage.output_tokens)
```